While reconciling invoices, a finance analyst finds that a recurring monthly charge for Claude disappeared in the same month as a usage credit the company had been receiving. The company moved from the Team plan to the Enterprise plan earlier, and she wants to know whether an admin changed something.

The Compliance API records that decision. In the activity feed at `GET /v1/compliance/activities`, `claude_enterprise_upgrade_credit_updated` appears when an organization admin cancels, or turns back on, the monthly usage credit that the organization receives for upgrading from Team to Enterprise. The recurring monthly charge that accompanies the credit is cancelled or turned back on together with it, which would explain both lines changing at once.

```http
GET /v1/compliance/activities?activity_types[]=claude_enterprise_upgrade_credit_updated
```

Cancelling and turning back on share this one activity type.